**When to schedule a daily Claude Tag recap**

A daily Claude Tag recap is a scheduled rollup, meaning a recurring summary that @Claude posts in a Slack channel. It is the better choice over one-off recaps when the first stretch of every morning goes to re-reading channels. Setup takes one Slack message that states the schedule and what to summarize. From then on, the rollup posts before you start the day.